Whenever a build of its royalty-statement plugin fails the content scan, a record label's pipeline exits on the spot. It seems safe, but it skips a step that should run every time.

For a plugin already pinned through the Plugins API (Claude Enterprise only), each build follows this order. Record the plugin's `latest_version_id`, then upload:

```
POST /v1/organizations/plugins/{plugin_id}/versions
```

Check the new version's `content_scan`. The build may be promoted if it is `null` or `completed` with `pass` or `warn`. On any other result, keep the version's ID and do not promote it in this run.

Either way, continue to setting the served version. With nothing to promote, send `served_version_id` with the version you want served, which sets the pin through the API again. Take that ID from the pipeline's own records, since the plugin's `served_version_id` might name a version saved in claude.ai.